Someone in the Model Context Protocol (MCP) project has to decide who becomes a Core Maintainer, who stops being one, and how a contested governance question is finally settled. SEP-2148 (MCP Contributor Ladder, a Specification Enhancement Proposal created 2026-01-15) assigns those duties, together with project-wide strategic direction, to the Lead Maintainer. These tasks come on top of the Core Maintainer duties, since a Lead Maintainer bears all of those as well.